Instructional content, behavior management and administrative work are the three areas in which teachers save hours every week with the help of one company's Claude-powered tools. Anthropic's customer case study reports that those teachers work in 90% of US elementary schools, and the education company supplying the tools is ClassDojo.